The MCP Enterprise Interest Group, a Model Context Protocol community group for production deployment requirements, has several concerns in common with the Financial Services IG, abbreviated FS-IG. The overlap covers compliance, audit and regulated environments. Where appropriate, cross-posting and joint sessions between the two Interest Groups are coordinated.